**Q: Aren't Cowork's "Auto" and "Act without asking" just two labels for the same thing? I was going to watch only one event.**

They are separate modes, so watch both. With "Act without asking", members let Claude act without asking for approval. With the "Auto" permission mode, members let Claude approve its own actions after a safety check. Disabling either one for the organization means members can no longer use that mode.

The Claude Compliance API gives each its own pair of activity types in `GET /v1/compliance/activities`:

- `org_cowork_act_without_asking_mode_enabled` and `org_cowork_act_without_asking_mode_disabled`
- `org_cowork_auto_mode_enabled` and `org_cowork_auto_mode_disabled`

List all four in `activity_types[]` to follow changes to both modes.